"Modern" and "legacy" are the two categories of protocol version in the backward-compatibility rules of the Model Context Protocol (MCP) stdio transport, specification 2026-07-28. Modern versions use per-request metadata; on stdio, the protocol version, per-request capabilities and optional client identity travel in `_meta.io.modelcontextprotocol/*` fields of the JSON-RPC message body. A legacy version requires an `initialize` handshake. Clients that support both SHOULD probe with `server/discover` to learn which kind a server uses.